**Where to find cost, events, and tool statistics for a session**

A session's cost, its raw events, statistics broken down by tool, and activity broken down by thread are all available in one place for Claude Managed Agents. A developer who wants any of these four opens the Console session viewer and looks at a single panel. In Anthropic's changelog entry dated August 19, 2026, that panel is named the Inspector.